**Decision Guide: Choosing Security Coverage as Code Volume Grows**

Teams shipping more AI-written code face several coverage decisions. Anthropic's choices, as described by Deputy CISO Jason Clinton on July 21, 2026, offer a reference point for each.

**Which code can be automated?** Anthropic tiers its codebase by risk and makes deliberate decisions about which parts to automate. Entire codebases keep strict human approval processes, so agents are not merging to production unchecked.

**How are automated approvals checked?** For code that Claude reviews and merges, every approval is logged along with the signals and reasoning behind it. Humans then review a sample weighted by risk.

**Which checks run on a pull request?** Anthropic combines agentic scans with SAST (static application security testing) tools, which post directly on pull requests. A further round of testing targets invariants, rules that must always hold, such as "user A can never read user B's data." That round triggers additional manual reviews.

**How often should running software be tested?** In staging, Anthropic uses external pentesting for major launches and periodic DAST (dynamic application security testing) scans to catch logic bugs that static scans have missed or cannot see. At the time of writing it was implementing continuous AI-powered DAST scans, aimed at system-level vulnerabilities where the assumptions between two or more services are incorrect. Clinton's principle is that "Dynamic testing should match deployment cadence."

**What will it cost?** Clinton warns that most scanning approaches, agentic or deterministic, are consumption based. Spending rises with code throughput, and each team must decide what level of coverage is appropriate for it. Anthropic accepts that its own costs will grow with code velocity but anticipates a falling unit cost, because it expects models to keep improving at coding.